Users of an interactive assistant notice the pause before the first words of a reply. On Claude Sonnet 5.5 that pause grows as effort rises. A line in the system prompt requesting less thinking is an undependable fix. The control that works is the effort level, the main setting for how much the model thinks. Latency-sensitive products, chat included, should begin at `medium` or `low` and go higher when answer quality calls for it.